**Q: Doesn't CoCounsel Legal just run a series of skills in order, one after the other?**

That describes how it used to work. CoCounsel Legal, Thomson Reuters' professional-grade legal AI platform, once ran separate skills one after another. According to Anthropic's July 8, 2026 article, it has since been rebuilt on the Claude Agent SDK and now plans, delegates and orchestrates across tools and content sources in real time. For the professional using it, the practical difference is being able to define the outcome instead of dictating every step. The same article states that customer data remains protected and is not used to train third-party models.